# Handing a blocked project delete to its owner: a message template (Compliance API)

An administrator calling `DELETE /v1/compliance/apps/projects/{project_id}` can get one of two 409 Conflict messages, and only one calls for this template.

- "cannot be deleted as it has chats attached to it. Delete or detach all chats, and try deleting the project again" comes from a classic project, where `is_coordinated` is `false`. Clearing the chats resolves it.
- "was not deleted as it has sessions attached to it that this API cannot delete" comes from a project in the new projects experience.

The second message has three possible causes. The project may hold a session the endpoint cannot delete, such as a thread connected to the owner's computer or a thread session that another user owns or started. A chat may be connected to the owner's computer. Or the project may have more than 5,000 sessions. Resending returns the same 409 until the cause is removed. The refused call deleted nothing, although sessions that an earlier request removed remain deleted.

When a connected thread is the suspected cause, the owner can act, so send something like this:

> We tried to delete your project and the request was refused, possibly because a thread is connected to your computer. Please do one of the following: disconnect the computer from the thread in Claude, resolve the thread, or delete the thread. Tell us when that is done and we will send the delete again. In most cases you can instead delete the project yourself in Claude, though that can also leave some sessions.

If neither the repeated API delete nor the owner's delete works, contact your Anthropic representative and include the `request-id` response header from the failed call.